**Claude Tag only speaks when spoken to, correct?**

That is mistaken. Claude Tag, which puts Anthropic's Claude into Slack as @Claude, is designed to act proactively, and Anthropic's product page says that @Claude "doesn't wait to be asked." It can surface a thread that went quiet, and it can post when a deploy is live. Tagging also runs in both directions: people tag @Claude to bring it into a conversation, and Claude can tag a person back when a decision needs that person's call.